Chat, recording, transcription and the command channel are each reached through an object of their own in the Zoom Video SDK for Web, and the main `client` hands those objects out. A developer who needs recording calls `client.getRecordingClient()`, chat needs `client.getChatClient()`, the command channel needs `client.getCommandClient()`, and transcription needs `client.getLiveTranscriptionClient()`. The Zoom plugin's guide groups them under the name feature clients.

```javascript
const client = ZoomVideo.createClient();
// after init and join
const recordingClient = client.getRecordingClient();
const commandClient = client.getCommandClient();
```